# Code Review: A Reviewer Subagent for Claude Code

A teammate submitted this custom subagent, a specialized assistant that Claude delegates to:

```markdown
---
name: code-reviewer
description: Helps with code.
tools: Read, Grep, Glob, Bash
model: inherit
---

You are a senior code reviewer ensuring high standards of code quality and security.
```

**Structure: approved.** The file is Markdown with YAML frontmatter between `---` lines. It holds `name`, `description`, a comma-separated `tools` list and `model`, and the instructions follow as the body.

**Description: change requested.** Claude reads the description to decide when to delegate, and "Helps with code" doesn't single out this subagent from a debugger. Anthropic's example `code-reviewer` reads:

```yaml
description: Expert code review specialist. Proactively reviews code for quality, security, and maintainability. Use immediately after writing or modifying code.
```

The last sentence is a cue for timing. Keep the text short as well, since the descriptions of all your non-built-in subagents share a 15,000-token budget.

**Tools: correct the pull request note.** The note calls this subagent read-only because Edit and Write are absent. That is wrong: Bash lets it change files. The tool list and `model: inherit` do match Anthropic's example.

**Body: expand.** The example reviewer runs git diff to see recent changes, then orders its feedback as critical issues, warnings, and suggestions. Add both.

**Adding Edit so it can apply fixes: declined.** That job belongs to a separate subagent. The example `debugger` uses `tools: Read, Edit, Bash, Grep, Glob`, and has Edit because repairing bugs requires code changes, whereas the reviewer's role is to report.